**All my personal skills are gone. Do I have to rewrite them?**

*I opened Claude Code this morning and several skill folders I made under `~/.claude/skills/` just aren't there anymore. I don't remember deleting anything!*

Before rewriting anything, look in `~/.claude/skills/.trash/`. That is the place to check when skill folders you created in `~/.claude/skills/`, the directory for personal skills, have vanished.

A known cause affects Claude Code versions before v2.1.280: a file called `manifest.json` in `~/.claude/skills/` made Claude Code move the skill folders it listed into a timestamped folder inside `.trash/`. If your skills are there, move each folder back into `~/.claude/skills/`. Don't put it off, since the restore has to happen before Claude Code deletes the trashed folder.